**Hi all, fairly new here. Context Editing in the Claude API is removing things at moments I didn't expect. Do I have any say over that?**

You do. What Context Editing clears is governed by its configuration, so the configuration is where to start debugging. Two parts of it matter for your question: the thresholds and the minimum-to-clear setting. Write down the values that your app uses for each, then compare them with the behavior you are seeing. It also helps to confirm what kind of content gets cleared, which the Context Editing documentation covers alongside those settings. Keep in mind while tuning that Context Editing affects the prompt cache, so watch caching as you change the configuration.